A JWT-SVID (identity token) from Idira Secure Workload Access (SWA) is checked for the audience `https://api.anthropic.com` even when the federation rule specifies no audience at all. A developer federating an SWA workload to the Claude API with Workload Identity Federation should therefore keep requesting that audience for the token, including when the rule's `match` block omits the `audience` field.